**What a Claude API key is and how it gets exposed**

A Claude API key is the credential that gives access to the Claude API, and it is tied to a Claude Console account. It resembles a credit card number: whoever obtains the key and uses it runs up charges that the account owner pays.

Accidental exposure is among the most frequent causes of leaks. Developers commit a plaintext key to a public GitHub repository, or they enter it into a third-party tool.

The first defense is to treat the key like a personal password and never share it. A person who needs the Claude API should get a key of their own. Keys do not belong in public discussions, emails or support tickets, and this holds even when the other party is Anthropic.

Third-party tools call for a judgment about trust. Uploading a key to a web-based IDE, a cloud provider or a CI/CD platform gives the developer of that tool access to the Claude Console account, so a provider whose reputation is not trusted should not receive the key. With a trusted provider, the key goes in as an encrypted secret and never directly into code or configuration files.

Public GitHub repositories have an extra layer of protection. Anthropic takes part in GitHub's Secret scanning partner program, under which GitHub scans public repositories for Claude API keys and immediately notifies Anthropic of a detection. Anthropic then deactivates the exposed key automatically and sends the affected user a detailed email. The right response to that email is to delete the key rather than turn it back on, create a new key, and update every app that used the old one.